When a legal task fits inside a single conversation, such as a question to the model, a research summary or an inline draft, Anthropic's legal industry guide points to Claude Chat. Its sample request is "Summarize this deposition transcript and flag inconsistencies." Ongoing matters are a poorer fit, because every conversation is a separate session. Chat runs at Claude.ai in the browser, on desktop and on mobile, is meant for all legal staff, and is frequently the first place a new user tries Claude.